Something made API traffic jump on Tuesday, and Wen, a backend engineer at a ticketing company, has to find out when it happened and which service caused it. Her own dashboard only shows a daily total.

The Usage page in the Claude Console, at platform.claude.com/usage, breaks API usage down by model, by date/time, and by API key. Its bar chart goes finer than a day: clicking into a bar gives hour and minute granularity. Wen clicks the tall Tuesday bar to see which hour and then which minutes carried the spike. Because each of her services uses its own API key, viewing the data by key points to the service responsible, and viewing it by model shows which model handled those calls. The page is visible to the Developer, Billing, and Admin roles.